Priya builds a Windows bot for an online tutoring company. The bot should begin grabbing frames whenever a tutor puts slides on screen and stop when the slides come down, without anyone pressing a button.

The Windows Meeting SDK screen share capture example in the partner-built Zoom plugin (anthropics/knowledge-work-plugins repository) wires this up in `onInMeeting(IMeetingService*)`. The function first calls `initializeShareCapture()`, which fetches the share and recording controllers. It then creates a `MeetingShareCtrlEventListener`, a class that runs one callback when another user starts sharing and a second callback when that user stops. `SetEvent()` registers it on the `IMeetingShareController`.

```cpp
initializeShareCapture(meetingService);
g_shareEventListener = new MeetingShareCtrlEventListener(
    [](unsigned int userId) { startShareCapture(); },
    []() { stopShareCapture(); }
);
g_shareController->SetEvent(g_shareEventListener);
```

Here `startShareCapture()` subscribes to the share frames and `stopShareCapture()` unsubscribes.